`generate_report` is the Python template that illustrates medium freedom in an Agent Skill. The Skill tells Claude to use it and customize it as needed:

```python
def generate_report(data, format="markdown", include_charts=True):
    # Process data
    # Generate output in specified format
    # Optionally include visualizations
```

The body holds only placeholder comments, one each for processing the data, producing output in the chosen format and optionally adding visualizations. Medium freedom, which uses pseudocode or scripts with parameters, fits cases like this one, where configuration affects behavior.